A freelance editor, Noor, has three concerns about the AI tools she uses. She doubts some of their claims, she feels they praise weak drafts too readily, and she wonders whether their answers lean one way. She would like names for these problems and ways to catch them.

Three explainers in Claude Academy's AI Fluency collection address them. "Why do AI models hallucinate?" explains what AI researchers mean by hallucination, why it may occur, and tactics for spotting it in conversations. "What is sycophancy in AI models?" covers the researchers' meaning of that term, when it is more likely to show up, and tactics to steer AI towards truth. "Why does bias exist in AI models?" describes what bias is, why it may occur, and tactics for spotting it. Noor will find them under "Understand how AI behaves".